An IT administrator receives a ticket from the marketing department: friends at other companies build presentations in their Claude chats, yet nobody here sees that option anywhere. The company is on an Enterprise plan.

The feature they are describing is Claude Slides, which builds a deck in a conversation with Claude for editing, presenting and downloading. On Team and Enterprise plans, an owner of the organization turns it on. The setting is under Organization settings > Artifacts. If the administrator is an owner, he goes there and turns Slides on; if he isn't, he passes the request to someone who is, because the marketers can't switch it on without being owners. Afterward, they can look under Artifacts > Make something new to see whether they can start a deck.